Claude Fable 5.2 is available on all paid Claude plans, Anthropic stated on November 12, 2026, though the way it draws on usage depends on the plan. Pro plans do not include Fable 5.2 in their limits, and neither do standard seats on Team plans and seat-based Enterprise plans. The exception is limited-time launch offers. Outside those offers, Fable 5.2 runs on usage credits for these plans and seats.